Lena, a release engineer, wants Claude to work with her team's container images, internal packages and stored files on AWS. She has read that Claude Tag places limits on some of this work, and she plans to get around them by saving a plain access key in a connector.

That plan won't remove the limits. In Claude Tag, a custom connector with the **AWS SigV4** credential type stores an access key ID and secret access key, and Agent Proxy signs each outbound request with them. The limits on Amazon ECR and AWS CodeArtifact, and the limits on object names, also apply to a stored access key.

Hostname support is a separate question. Agent Proxy can sign requests to the Amazon ECR API host `api.ecr.us-east-1.amazonaws.com`, and the ECR limits still hold for that connector. Lena should check both sets of limits before designing the workflow.